`owned_projects_access_restored` is an activity type in the Claude Compliance API, with the schema object `OwnedProjectsAccessRestored`. Returned by `GET /v1/compliance/activities`, it records that access to owned projects was restored. The activity includes an `actor`, such as an `APIActor` or `UserActor`. Its `user_id` field is the tagged ID of the member whose access to their owned projects was restored, when known, so the field is optional and may be null. The fields `id`, `created_at`, `organization_id` and `organization_uuid` are optional as well.